**Why one pull request can carry several classifier charges in Claude Approvals**

Several charges for a single classifier can follow an error, because Claude Approvals may restart the run on its own, possibly multiple times, and bills each attempt. Getting no answer does not cancel the charge. Neither observe mode nor listing the classifier under `advisory` makes a run free. All of this follows from one billing rule in Claude Approvals (public beta, Team and Enterprise plans): for a custom classifier, `repo/<name>`, each run is billed to the organization's usage credits.